**Worked example: one transcript write under the EFS transcripts role**

Suppose Anthropic stores a transcript in a customer-held Amazon S3 bucket set up with the Enterprise Frontier Safeguards (EFS) Terraform file for Claude Platform. The request has to clear three sets of conditions.

*Assuming the role.* Anthropic's caller assumes the transcripts role with the source identity `anthropic-efs-transcripts`, a name that states the session's purpose. `sts:AssumeRole` succeeds only if `aws:PrincipalOrgID`, `sts:ExternalId` and `sts:SourceIdentity` hold the expected values, the caller's ARN matches this role's caller pattern, and the ARN is not caught by the pathed-roles pattern. Setting the identity through `sts:SetSourceIdentity` faces the same checks except for the external ID. The review role's trust policy has the same form.

*Putting the object.* The policy `anthropic-efs-transcripts-<bucket_name>` allows `s3:PutObject` on `transcripts/*` under this condition:

```hcl
Condition = {
  StringEquals = {
    "aws:SourceIdentity"                             = "anthropic-efs-transcripts"
    "s3:x-amz-server-side-encryption"                = "aws:kms"
    "s3:x-amz-server-side-encryption-aws-kms-key-id" = aws_kms_key.retention.arn
  }
  Null = { "s3:if-none-match" = "false" }
}
```

The write requests SSE-KMS encryption, gives the full ARN of the bucket's key, and includes `If-None-Match`. If the object name is already in use, S3 refuses the write.

*Using the key.* `EncryptAndDecryptThroughS3` supplies `kms:GenerateDataKey` and `kms:Decrypt` on the bucket's KMS key. Its `kms:ViaService` condition restricts that use to calls made through S3. The verify and review roles have the same statement.

Once written, the transcript can't be read back by this role, since its policy never grants `s3:GetObject`. Deleting it for good takes another identity, `anthropic-efs-transcripts-removal`, which holds `s3:ListBucketVersions` and `s3:DeleteObjectVersion` for all of `transcripts/*`.